# Design note: why MCP Events has no flow control

SEP-3415 (created 2026-10-05, Final) defines the Events extension for the Model Context Protocol, through which clients receive upstream events by poll, push or webhook. This note describes the design as accepted, and the current specification governs any later change.

**Decision.** This revision contains no protocol-level flow control. It has neither credit-based nor token-based backpressure, meaning a way for a slow consumer to hold back a producer.

**Reasoning.** LLM inference dominates the pipeline, since a single event may take seconds to minutes of model time. Delivery rates from typical upstream sources are negligible beside that. The system is bound by the consumer and not by the producer.

**Mechanisms considered sufficient.**

- *Transport backpressure.* When a client stops reading from the connection, TCP flow control throttles the server. OS pipe buffers have the same effect on stdio.
- *Server-controlled frequency.* In push mode, the server chooses how often it checks upstream sources and delivers events. In poll mode, `nextPollMs` lets the server throttle the client explicitly.
- *Webhook throttling visibility.* A server that rate-limits outbound webhook deliveries reports `deliveryStatus.throttled` and `retryAfterMs` on the next subscription refresh. These fields are a visibility hint for the client and are not a backpressure mechanism.
- *Client-side prioritization.* The client SDK can rank waiting events by type, severity or recency, and can keep a queue per subscription so that a slow event does not delay later ones.

**Known gap.** A push client that reconnects with a stale cursor (its resume position) may receive a large backlog burst. Poll bounds this with `maxEvents` and `hasMore`, and push has no equivalent. TCP backpressure and server-side pacing cover it for now. A credit-based flow control extension can be added later without breaking the existing protocol.